To know which files belong to which tasting event, a wine importer's developer keeps a hand-built table that links file names to agent runs. The table drifts out of date.

The Anthropic Java SDK can ask that question directly for Claude Managed Agents (beta). Setting `.scopeId(session.id())` on `FileListParams` limits the listing to a single session, and the request also names the beta `managed-agents-2026-04-01` through `.addBeta(...)`.

```java
var page = client.beta().files().list(FileListParams.builder()
    .scopeId(session.id())
    .addBeta("managed-agents-2026-04-01")
    .build());
for (var entry : page.autoPager()) {
    if (!entry.downloadable().orElse(false)) continue;
    System.out.println(entry.id() + " " + entry.filename());
}
```

One thing can surprise the importer: the result is not only what the agent produced. Files mounted into the session, such as the stock list supplied as input, appear alongside the output files. Check `downloadable()` on each entry before downloading it; `orElse(false)` treats a missing value as not downloadable. Fresh outputs may also need a few seconds after idle to show up.